Gemini MCP, the plugin that links Claude to the Gemini digital-asset exchange, goes beyond public market data by adding account-level insight. It gives the assistant access to the user's own trading data, including balances, positions, open and historical orders, account summaries and trades. The access is read-only. The plugin's listing on claude.com states: "The server never stores your credentials or moves funds."